**Q: Quick check: if my Claude Code mod stores a value with `lasts: "transcript"`, it's still there after compaction?**

Yes. Claude Code 2.1.333 added `lasts: "transcript"` as an option on `$.state.set`, the call that a mod (plugin code using Claude Code's `$` APIs) uses to set a value. A value set this way survives compaction. It also comes back when the session is resumed and when it is forked, and it follows a rewind. All four behaviors (resume, fork, rewind and compaction) come from that one option on `$.state.set`.